An SSH session in the desktop app needs two terminals when you manually update a stale Claude Code plugin, meaning a marketplace plugin that isn't on your claude.ai account. The plugin can be on the SSH host or on your own computer, so open a terminal on each, with the host's terminal in the session's folder. Run `claude plugin list` in both. Wherever the list shows the plugin, run `claude plugin update` once per scope, for example `claude plugin update formatter@my-marketplace --scope project`, and then start a new session.